Write tool capture recovers a plan that a Claude Agent SDK (Python) agent in plan mode (`permission_mode="plan"`) saved to a file even though the prompt told it not to. The code monitors the message stream for Write tool calls and extracts the `content` parameter being written. For each `block` in `msg.content`, with `write_tool_content` as a list:

```python
if hasattr(block, "type") and block.type == "tool_use":
    if hasattr(block, "name") and block.name == "Write":
        if hasattr(block, "input") and isinstance(block.input, dict):
            if "content" in block.input:
                write_tool_content.append(block.input["content"])
```